The Python constant `STATIC_GREETINGS_AND_GENERAL` supplies the prompt text for the "Greeting and general guidance" task in Anthropic's Claude car insurance support example. Inside `<static_context>` tags it carries an about blurb, a product list, business hours and a customer service number. The version below omits most of the blurb:

```python
STATIC_GREETINGS_AND_GENERAL = """
<static_context>
Acme Auto Insurance: Your Trusted Companion on the Road

About:
...

Acme Insurance offers the following products:
- Car insurance
- Electric car insurance
- Two-wheeler insurance

Business hours: Monday-Friday, 9 AM - 5 PM EST
Customer service number: 1-800-123-4567
</static_context>
"""
```

Because each task gets its own part of the prompt, debugging is easier: a developer can quickly adjust one part at a time.